The Compliance API can't be turned off by you in a Claude Console organization that has Enterprise Frontier Safeguards (EFS), a beta offering on Claude Platform. Its reach has a boundary when the Console organization sits under a parent organization: the Compliance API doesn't spread up to that parent, and it doesn't spread to the other organizations under the parent either.